**The same dollars appear under two headings**

A music label's finance spreadsheet pulls Claude spending by product each morning and evening and keeps every row it has seen. Yesterday's tab now shows one amount under a blank product and a matching amount under chat.

That blank is expected. In a Claude Enterprise Analytics API cost or usage report grouped by `product`, rows for usage or cost that isn't attributed to a known product have `product: null`. Some usage and cost from the most recent hours can land there, and a later data refresh assigns its product. The morning pull stored the cost as unattributed, and the next pull returned it again under its product.

Whenever the spreadsheet requests recent days again, it should replace the stored rows for those days with the new response instead of merging them. Clearing yesterday's rows first, including the `product: null` row, keeps each cost counted once.